Safety evaluations for Claude Fable 5.2 (`claude-fable-5-2`), along with the decisions made about deploying it, are documented by Anthropic. The same document reports on Claude Mythos 5.2, the model that shares Claude Fable 5.2's specifications and pricing and is limited to organizations verified through Anthropic's verification programs. A reader researching either model needs just this one document, the joint system card for Claude Fable 5.2 and Claude Mythos 5.2.